The Claude add-ins for Excel, PowerPoint, Word, and Outlook share one conversation: Claude keeps its context when the user switches from one app to another. Anthropic illustrates this with a four-step sequence. A user triages an email in Outlook, drafts the memo in Word, builds the analysis in Excel, and turns it into a deck in PowerPoint, and the user never has to explain the work again.